The IT director of a contract research firm has had three messages this week from staff who want Claude to look up clinical studies for them. He is an Owner of the firm's Claude organization and wants to add that ability for the team.

What the staff are asking for is the ClinicalTrials.gov connector, a remote connector that gives Claude access to the NIH/NLM registry of over 500,000 trials. On Claude Team and Enterprise plans, an organization Owner adds it in four steps:

1. Navigate to Admin settings > Connectors.
2. Click "Browse connectors".
3. Click "ClinicalTrials.gov".
4. Click "Add to your team".

These steps in Admin settings are the Owner's route. Individual Claude users have their own: Settings > Connectors, find "ClinicalTrials.gov", then click "Connect".